**Q: I'm new to Claude for Manufacturing. A colleague said rfq-to-quote is meant to put the whole quote in the chat reply even when it saves a file. True?**

Yes. The rfq-to-quote skill tells Claude to print every document it produces in the reply, in full. Saving a copy as Word or Excel is fine (never `.txt`), but a file instead of the reply is not, because "a document only on disk has been neither seen nor checked." Two related instructions apply. A record handed to another skill is saved and summarised, never pasted as raw YAML. The name on an approval is asked for, never taken from the account.